`claude plugin install`, the shell command for installing a Claude Code plugin, doesn't treat a repeat install as a failure. When the plugin is already installed at the target scope, the command exits 0 after printing this line:

```text
Plugin "<name>@<marketplace>" is already installed (scope: user)
```

If the plugin's cache directory is missing, running the same command re-downloads it.